Once a quarter, the analyst at an online bookstore tidies up the company's Mixpanel account. Some labels are outdated, a few new ones are needed, and a backlog of flagged problems is waiting. He wonders which of these chores he could handle from a Claude conversation.

Six tools in the Mixpanel connector for Claude apply to tags, issues and Lexicon. Tags have three: Create-Tag, Rename-Tag and Delete-Tag. Issues have two: Get-Issues and Dismiss-Issues. The sixth is Get-Lexicon-URL. These sit alongside two uses that the connector's listing names, managing Lexicon metadata and resolving data quality issues. For his cleanup, that means a tool each for adding, renaming and removing a tag, plus one for getting issues and one for dismissing them. The connector is added with "Add to Claude" on its marketplace listing on claude.com.